**I was going to give my Claude Code GitHub Action workflows write access to everything and merge whatever Claude pushes. Bad idea?**

Change both parts of that plan. Grant each workflow only the permissions it needs, and review Claude's changes before you merge them. What a workflow needs depends on its job. A daily report that reads commits and issues works with this set:

```yaml
permissions:
  contents: read
  issues: read
  id-token: write
```

A workflow that answers `@claude` mentions and implements changes uses `contents: write`, `pull-requests: write`, `issues: write`, `id-token: write` and `actions: read`. The `id-token: write` permission is required for the Claude Code GitHub Action's default GitHub App authentication.